Is a Claude Managed Agents session restricted to a single GitHub repository? It is not. A change that touches both `https://github.com/org/frontend` and `https://github.com/org/backend` can be handled in one session that mounts the first at `/workspace/frontend` and the second at `/workspace/backend`. Both mounts state their GitHub token in `AuthorizationToken`. With the Go SDK's beta API, the way to get there is one more `OfGitHubRepository` entry per repository in `Resources`.

```go
session, err := client.Beta.Sessions.New(ctx, anthropic.BetaSessionNewParams{
    Agent:         anthropic.BetaSessionNewParamsAgentUnion{OfString: anthropic.String(agent.ID)},
    EnvironmentID: environment.ID,
    Resources: []anthropic.BetaSessionNewParamsResourceUnion{
        {OfGitHubRepository: &anthropic.BetaManagedAgentsGitHubRepositoryResourceParams{
            URL:                "https://github.com/org/frontend",
            MountPath:          anthropic.String("/workspace/frontend"),
            AuthorizationToken: "ghp_your_github_token",
        }},
        {OfGitHubRepository: &anthropic.BetaManagedAgentsGitHubRepositoryResourceParams{
            URL:                "https://github.com/org/backend",
            MountPath:          anthropic.String("/workspace/backend"),
            AuthorizationToken: "ghp_your_github_token",
        }},
    },
})
```